The owner of a bicycle repair shop has two chores in mind. She wants to check on a trade she requested and perhaps call it off, and she wants to sort her holdings into sets she can look at separately.

Tools for both appear in the Scalable Capital plugin for Claude. Its order-related tools include `cancel_order`, `get_trade_request_status` and `list_order_venues`. Its portfolio group tools include `create_portfolio_group`, `add_portfolio_group_holdings`, `get_portfolio_group` and `list_portfolio_groups`. She first has to authorise the connection between her Scalable account and Claude. For the buy and sell orders she prepares, the plugin's listing says to confirm each order in chat and approve it in the Scalable App on her phone, and it notes that she bears the risks of investing.